`ANTHROPIC_API_KEY` is the environment variable that holds a Developer API key, the secret that lets code call the Claude API. The Claude SDK and the CLI read it automatically. Set it in bash like this, replacing the placeholder with your key:

```bash
export ANTHROPIC_API_KEY="sk-ant-..."
```

This command sets the variable for the current shell session only.